Limiting how many RBAC (role-based access control) Roles the Anthropic Terraform provider fetches takes one Number argument on the `anthropic_rbac_roles` data source. A value of 0 imposes no cap, and omitting the argument has the same effect: every item is fetched. That argument, the only optional one in the data source's schema, is `max_items`.

```hcl
data "anthropic_rbac_roles" "every_role" {
  max_items = 0 # same as leaving it unset
}
```